"Session" is the term Claude Managed Agents uses for a run of an agent. Two configurations stand behind it: the agent config (tools, skills, model, system prompt) and the environment config (the sandbox). Both are reusable, while a session is the individual run. Anthropic provisions a sandboxed container per session for the agent's tools, unless the environment is `self_hosted`, and credentials bind at session setup through `sessions.create()`.